Some months after rolling out an AI coding assistant, the head of a game studio's tools group has two open questions: is more work getting done, and who on the team actually uses the thing? The Claude Code ROI Measurement Guide, found in the GitHub repository anthropics/claude-code-monitoring-guide, tracks a group of metrics for each. Under productivity it follows PR count (the number of pull requests), commit frequency and session duration. Under team analytics it follows usage by developer and adoption rates. She would look to the productivity metrics for the first question and to team analytics for the second. These two groups sit beside cost metrics and token usage in a guide whose purpose is measuring the return on investment (ROI) of Claude Code.